In a Claude Messages API request, `input_examples` is a key of the tool definition at the same level as `name`, `description` and `input_schema`. This Python dictionary is one entry of the `tools` list:

```python
{
    "name": "get_weather",
    "description": "Get the current weather in a given location",
    "input_schema": {
        "type": "object",
        "properties": {
            "location": {"type": "string"},
            "unit": {"type": "string", "enum": ["celsius", "fahrenheit"]},
        },
        "required": ["location"],
    },
    "input_examples": [
        {"location": "San Francisco, CA", "unit": "fahrenheit"},
        {"location": "Tokyo, Japan", "unit": "celsius"},
        {"location": "New York, NY"},
    ],
}
```

The first two examples set both parameters. The third leaves out `unit`, which is valid because only `location` is required.